A report that expects one access record for each kind of customer data will come up empty in one place on Claude Platform. A platform serving customers with Enterprise Frontier Safeguards (EFS) finds nothing for their Sealed Safety Data, and the reason is coverage: for safety data in a bucket, there is currently no Access Transparency record.